**How Claude Desktop finds the login server for your MCP server**

Dmitri built an MCP server for his warehouse's inventory data and wonders how Claude Desktop learns where users should log in. For a managed MCP server, the answer is the protected-resource metadata. Claude Desktop reads it from the `resource_metadata` URL in the `WWW-Authenticate` header, or from `/.well-known/oauth-protected-resource`.

Two things in that document matter. Its `resource` value, which Claude Desktop sends as the OAuth `resource` parameter, must be the server URL or a parent path on the same origin. For a server at `https://mcp.example.com/mcp`, a value on another host doesn't match. The metadata must also list Dmitri's authorization server first.

If the MCP server publishes no such metadata, Claude Desktop looks for the authorization server's metadata on the MCP server's own origin instead.